**If I unlink a customer in Linked billing, can I still bill their usage for a while?**

No. In Claude Platform OAuth Linked billing, which is in beta, unlinking ends the connection, the record that ties the customer's Claude organization to their user profile in your organization. New requests that bill that customer are stopped from then on. Billing comes back only after the customer approves your app again and your back end exchanges the code from that new approval. The approval alone isn't the finish line: the code exchange is the step that restores billing. Treat an unlink as the start of a billing gap that lasts until that exchange is done.